**Q: A colleague told me `workspace_geo` is fixed once the workspace exists. True?**

A: True. In the `anthropic_beta_workspace` resource of the Anthropic Terraform provider, `data_residency.workspace_geo` is the geographic region for workspace data storage, and it is immutable after creation. You can set it only when the resource is created, and a Terraform plan that changes it fails.

The only available value is "us", which is also the default if you omit the argument. Keep it distinct from the two other arguments in the `data_residency` block, `allowed_inference_geos` and `default_inference_geo`, which concern inference geos. For example, `default_inference_geo` accepts "global" or "us", while `workspace_geo` accepts only "us".